# What silence means: unanswered questions in Claude API latency work

Someone tuning the speed of a Claude API application on an owner's behalf often has to proceed with questions open. Each open question has a defined reading, and none of them lets the work spend more or accept worse results than today.

| Open question | If the owner answered | If not |
|---|---|---|
| May timed runs be billed? | The expected cost was stated, approved, and the runs proceed | Nothing billed runs |
| May cost per task rise? | A paid change such as fast mode or hedged requests is reported as fitting the limit or not, with its price | No extra cost |
| May quality fall? | With a drop allowed, the floor is the owner's number, or else the eval's passing score | No worse than today, within the noise |
| May a second watched wait get longer? | The worst acceptable value they gave applies | No worse than today |

The *eval* is the project's own test of answer quality. A *second wait* is one that users notice besides the wait being shortened, for example the first visible output while the target is the whole task's time. It comes into play when a candidate change moves it the wrong way.

Two rows need a further word. An owner who declines the test spend does not end the work, which continues on estimates; the approval exists because timing a change sends real, billed API requests. And a paid change that exceeds the limit is not removed from the report. It is described with its price as "above your cost limit", and where that limit is only the default, the label says so.